Each value of the Claude API refusal category comes with two practical pieces of information in Anthropic's reference, in addition to what the value covers. One is which models return that value. The other is how a developer should handle it. The refusal category is part of how a refusal, the response to a refused request, is described, and its values are documented individually.